**Don't throw away the reply you weren't expecting**

A screenplay-formatting tool tries to continue a paused scene on a Claude API message thread and gets an `error_code` starting with `thread_`. While working through the recovery steps, it receives a response newer than the one it was continuing from. The developer's code discards it as a duplicate and retries with the saved token.

Under Resumable Messages (beta, headers `resumption-2026-10-08` and `message-threads-2026-08-12`), that newer response belongs to the turn. The tool should handle it as the turn's next response, keeping its complete blocks and checking how it stopped, just as it would after a successful continue request.

If the newer response paused, its token replaces the saved one and is used from then on. The tool's stored token should therefore be overwritten during error recovery too, not only on the normal path.